What should go in the dropdown? A developer on a wedding venue booking platform is adding a "report a problem" button beside each Claude-written summary of a vendor contract. The reports are meant to become material for training the model later, and a free-text box has so far produced comments like "bad."

Identifying errors is the first step of fine-tuning, the technique of retraining Claude on a custom dataset (currently offered only through Amazon Bedrock). Three kinds of inadequate summary make good starting categories:

- **Missing critical legal details**, such as a summary that skips a caterer's cancellation fee.
- **Misunderstood context**, such as treating an optional add-on as a binding obligation.
- **Inappropriate legal terminology**, such as calling a deposit a penalty.

These are examples rather than a closed list, so an "other" option fits too. Each flagged contract can later be paired with a corrected summary in the dataset.